**A session from start to resume: what Claude Code 2.1.318 changed at each stage**

The changes below, all listed under Claude Code 2.1.318, are arranged by the point in a session's life where they take effect.

**At the start.** A cloud session on an Anthropic-hosted environment can begin with no repository chosen. The new choice is called the No repository option.

**Three minutes into a shell command.** A background subagent, which is a secondary agent working apart from the main conversation, sends its shell command to the background after 3 minutes. This holds on every provider, and it is meant to stop the prompt cache from expiring during the command.

**From one run to the next.** Runs with nobody attending, meaning `claude -p` and SDK apps, used to rewrite `~/.claude.json` every time. They now leave the file alone when nothing in it changed.

**On resuming an old conversation.** This stage depends on three version numbers:

- **2.1.286 or earlier:** the versions on which the affected conversations were started.
- **2.1.288:** the release with a fix that kept the model's earlier thinking when such a conversation was resumed.
- **2.1.318:** the release that removed the fix.

A conversation begun on 2.1.286 or earlier and resumed on 2.1.318 can therefore lose the earlier thinking. The changelog's wording is that the thinking "can now be dropped".